Mei came back to her desk after a long afternoon of interviews and reopened the VS Code panel where she had been refactoring a mobile app with Claude. A notice she had not seen before mentioned "a summary written while you were away," and she wanted to know what had happened to her chat.

That notice comes from idle compaction. When a conversation of 200K tokens or more has been left idle for about an hour, it is summarized, so that if the prompt cache has expired, the next message sends the summary instead of the whole conversation. The notice tells the user that this has taken place. It appears in the VS Code extension and in Claude Desktop's Code tab, so Mei would see the same words, "a summary written while you were away," after a similar break in either tool.